**`anthropic-efs-transcripts-check`**

`anthropic-efs-transcripts-check` is the source identity (the `aws:SourceIdentity` value) that the setup check uses with the transcripts role in the Enterprise Frontier Safeguards (EFS) Terraform file for a customer-held Amazon S3 bucket on Claude Platform. Its S3 access stops at `transcripts/test-setup/*`. There it can write a probe object, provided the write uses SSE-KMS, names the key's ARN and carries `If-None-Match`. It can also list the probe's versions and remove the probe.

```hcl
{
  Sid       = "SetupCheckRemovesItsProbe"
  Effect    = "Allow"
  Action    = ["s3:DeleteObject", "s3:DeleteObjectVersion"]
  Resource  = "${local.bucket_arn}/transcripts/test-setup/*"
  Condition = { StringEquals = { "aws:SourceIdentity" = "anthropic-efs-transcripts-check" } }
},
```